**Having a Skill post results to our own REST service**

*Plan: a Skill runs through the Claude API, builds a spreadsheet, then sends a summary to our inventory endpoint. It's our own service, so surely that's allowed?*

Who owns the service makes no difference. An Agent Skill (a package of instructions, scripts and resources that Claude uses when relevant) has no network access on the Claude API. It can't make external API calls and it can't reach the internet, so the step that posts to your inventory endpoint won't work from inside the Skill. Design the Skill so that its work needs no outside connection. This limit belongs to the Claude API surface: Skills in Claude Code have full network access, and on claude.ai the access varies with user or admin settings.